For a database migration with a dozen ordered steps, Fatima has been asking Claude to keep a scratch file of what is done and what is blocked by what. She wonders whether something built in tracks this.

Claude Code has four task-tracking tools. `TaskCreate` creates a new task in the task list. `TaskGet` retrieves the details of one specific task. `TaskList` lists all tasks with their current status. `TaskUpdate` updates a task's status, dependencies or details, and it also deletes tasks. Dependencies cover Fatima's record of which step waits on which. Availability depends on the model: the four tools are provided by default only on certain models, and on other models when you opt in. If her session lacks them, the model she selected is the thing to check.